**What happens to a truncated reply from Claude**

A reply from Claude can end before it is finished. The Model Context Protocol (MCP) tutorial client, docs version 2026-07-28, still prints the partial text, but it marks the text as incomplete; the TypeScript version appends the line `[Reply cut off at the max_tokens limit]`. The fragment is never saved to the conversation history, so later requests to the Anthropic Messages API do not include it. The client recognizes this situation by reading the response's `stop_reason` field and finding the value `max_tokens`.